**New to self-hosting Managed Agents. The SDK seems to have several ways to run a worker, so which should I pick?**

The Python, TypeScript, and Go SDKs give Claude Managed Agents (beta) three helpers with different levels of control.

* **`EnvironmentWorker`** fits most cases. It covers polling, setup, and tool runs end to end.
* **`work.poller()`** (TypeScript: `new WorkPoller()`; Go: `environments.NewWorkPoller()`) polls the work queue and hands over each claimed session. Choose it when you decide what happens next, such as launching a sandbox instead of running tools in process.
* **`client.beta.sessions.events.tool_runner()`** (TypeScript: `client.beta.sessions.events.toolRunner()`; Go: `client.Beta.Sessions.Events.NewToolRunner()`) runs the tool calls of one session, given the session ID and a tool list. It suits code that has already claimed the work and only needs tools run.